Samir builds market reports and keeps running out of web lookups partway through his Claude Code sessions. He'd like to remove the ceiling entirely and is looking for an off switch.

Claude Code doesn't have one: the cap on WebSearch calls can be raised but not turned off. An interactive terminal session starts with a limit of 200 calls to WebSearch, the built-in tool that queries Anthropic's web search backend. To lift it, Samir sets the `CLAUDE_CODE_MAX_WEB_SEARCHES_PER_SESSION` environment variable to a positive whole number:

```bash
export CLAUDE_CODE_MAX_WEB_SEARCHES_PER_SESSION=500
```

With that value the cap becomes 500 calls. Because searches made by subagents count against the same limit as the main conversation, he should pick a number large enough for both when he runs parallel research.